**Q: Is the warning at the top of ip-legal clearance memos optional?**

No. The trademark `clearance` skill in the IP Counsel plugin (`ip-legal`) of anthropics/claude-for-legal tells Claude to place a disclaimer at the top of every output, and its instruction reads: "Say this at the top of every output. Do not drop it. Do not soften it." The disclaimer begins "This is a first pass, not a clearance opinion." It goes on to describe what a real clearance opinion requires, and it closes by saying that a registered trademark attorney evaluates before anyone adopts, files or invests in the mark.